`computer_toolset_20260801` names the toolset through which Claude interacts with a desktop environment autonomously. With it, Claude takes screenshots and controls the mouse and keyboard. Anthropic defines the toolset, and it is a client toolset, which means your application carries out each call in an environment you control. One limitation applies: the computer use tool isn't currently available in Claude Managed Agents.